**Keeping a Claude Code fork's edits out of your checkout**

A fork, the Claude Code subagent that carries the full conversation history, may change files as part of its task. Those changes can land in a separate git worktree rather than in your own checkout. Claude arranges this when it starts the fork through the Agent tool, by passing `isolation` with the value `"worktree"`:

```text
isolation: "worktree"
```

It is an option available to Claude on that Agent tool call, not something every fork gets.